Individual text fragments in a Claude Managed Agents live preview cannot be told apart by an ID or a processing timestamp, because preview events have neither an `id` nor a `processed_at` of their own. All that they state is which event they belong to. A client grouping fragments can depend on that one value staying constant from announcement to final delivery, under three field names: `event_start.event.id`, `event_delta.event_id`, and the buffered event's `id`.